A Claude in Chrome side panel running as a Claude Cowork session saves its conversations: each one appears in your history like any other Cowork session. Sessions live with your Claude account rather than the machine where they started, so you can pick one up on the web, in Claude Desktop, or on Claude Mobile. Skills, plugins, and connectors behave as they do in Cowork on desktop, and a skill saved in the side panel runs from any surface. This mode applies on Max, Ultra, and Team, on Pro as the rollout reaches you, and on Enterprise where an admin has enabled it.